While following a Claude chatbot notebook, Ahmed found that his `combined_df` variable held `None` instead of a table of articles, and the cell output ended with a line about having nothing to join.

That outcome is built into `download_and_combine_parquet_files`, the Python helper in the Claude Cookbook tutorial "How to build a RAG system using Claude and MongoDB" (March 6, 2024). The helper collects one pandas DataFrame per successfully downloaded Parquet file in `all_dataframes`, then finishes this way:

```python
if all_dataframes:
    combined_df = pd.concat(all_dataframes, ignore_index=True)
    return combined_df
else:
    print("No dataframes to concatenate.")
    return None
```

When at least one file arrived, `pd.concat` merges the DataFrames and `ignore_index=True` reindexes the combined result. When none arrived, the function prints "No dataframes to concatenate." and returns `None`. For each response other than status 200, the helper also prints the URL and status code, which Ahmed can check.